**When the batch tool pattern helps**

The batch tool pattern gives Claude one developer-defined tool that invokes several other tools simultaneously. It is particularly useful when a workflow has multiple independent operations, meaning that none depends on another and all can be executed at the same time. The Claude Academy course "Claude with Amazon Bedrock" describes the pattern as "tricking" Claude into grouping its calls, and notes that it can significantly improve the efficiency of tool-calling workflows.